# An interview on reach: what a Claude Managed Agents agent can call and contact

**Q: In the TypeScript SDK, where are an agent's tools decided?**

In the `tools` array passed to `client.beta.agents.create`. Built-in tools arrive through one entry and your own tools sit beside it:

```typescript
tools: [
  {
    type: "agent_toolset_20260401",
    default_config: { enabled: true, permission_policy: { type: "auto" } },
    configs: [
      { name: "web_fetch", enabled: false },
      { name: "web_search", enabled: false },
    ],
  },
  {
    type: "custom",
    name: "run_tests",
    description: "Run the test suite",
    input_schema: {
      type: "object",
      properties: {
        test_path: { type: "string", description: "Path to test file" },
      },
      required: ["test_path"],
    },
    permission_policy: { type: "auto" },
  },
]
```

**Q: How do `default_config` and `configs` relate?**

The first gives the built-in tools their defaults, here enabled and under the `auto` policy. The second names individual tools, and in this case turns off `web_fetch` and `web_search`.

**Q: What does the custom entry declare?**

A name, a description, a permission policy and an input schema. For `run_tests`, the input is an object whose single required property is the string `test_path`.

**Q: Does `auto` mean that nothing ever waits for me?**

No. Under `auto` a call can pause for your approval. Answer `deny` when nobody is watching the run, and never answer `allow` to every paused call.

**Q: Once the web tools are on, how far do they reach?**

That depends on the environment's networking mode. Under `limited`, they reach only the hosts in `allowed_hosts`. The alternative, `unrestricted`, covers jobs whose sites are unknown beforehand, and it opens full egress for the whole sandbox, well beyond those two tools. Present it to the user with that warning, let them decide, and keep secrets and sensitive files out of such a sandbox.